**When Claude can't see the mockup from an hour ago**

Tomás is rebuilding a restaurant's website in Claude Code. He shared the client's logo mockup at the start, followed by dozens of browser screenshots and a few PDF menus. Now he asks Claude to match the header to that first mockup, and Claude no longer has it.

Every Claude Code request faces two limits on images and PDFs: the API's limit on how many a request can carry, and Claude Code's own cap on their total size. When the next request would go past either one, Claude Code removes a batch of older images and PDFs from what it sends. Claude can no longer see anything in that batch. The fix for Tomás is to share the mockup again, which is what to do whenever Claude needs an image that was removed.